Defects carry heavy consequences in code that runs in the most privileged process rather than a sandboxed or privilege-separated child, lets input influence privilege operations, process creation or filesystem access, changes session or connection state that outlasts one message, or handles credentials and decides authentication. The same holds where code sizes or indexes memory from attacker-controlled lengths and counts, applies cryptography to material an attacker supplied, or decodes attacker-controlled protocol messages, certificates, compressed payloads or file formats. Paths with any of these properties are labeled sensitive by the Claude Security plugin's Early Reachability Audit, which requires the demonstrating code beside each recorded property.